**Do I need a lookup table between `uuid` and `organization_uuid`?**

*The organization list says `uuid`, chat records say `organization_uuid`, and URLs say `{org_uuid}`. Three names makes me nervous that these are three different IDs.*

All three carry the same value, so no mapping table is needed. The `uuid` from the Compliance API's List organizations endpoint is the canonical organization identifier for downstream lookups. Put it straight into the `{org_uuid}` path parameter on per-organization endpoints, as in `/v1/compliance/organizations/91012d09-e48b-438e-a489-1bebfd8fa6f9/users`. It also equals `organization_uuid` on Activity Feed, chat, project, and session records, so you can join `uuid` to `organization_uuid` directly. The field to be careful with is `organization_id`, which holds an `org_`-prefixed form on Activity Feed, chat, and project records.